A hobbyist is writing Model Context Protocol (MCP) tools for a recipe collection. He wants to call one `crème_brûlée` and another `recipes:search`, and he is unsure which symbols are acceptable.

SEP-986, the MCP proposal on tool name format (created 2025-07-16, Final status), lists the allowed characters: uppercase and lowercase ASCII letters (A-Z, a-z), digits (0-9), underscore (`_`), dash (`-`), dot (`.`) and forward slash (`/`). Accented letters are not ASCII letters, and the colon is absent from the list, so neither of his names conforms. He can write `creme_brulee` for the first and `recipes.search` or `recipes/search` for the second, using only listed characters.

Since SEP-986 records the design as accepted and leaves out later protocol changes, he should verify the character set against the current MCP specification and its changelog, which are authoritative.